**Q: tfcompat printed this on my terraform-provider-anthropic branch and I can't parse it. What am I looking at?**

```
✗ reference  anthropic_beta_agent  [validate] — parts/output.t0_49
      tools.agent_toolset_20260401.configs.name — Unsupported attribute: This object does not have an attribute named "name".
```

That is one finding from `tfcompat`, the tool that reports where a provider built from checkout NEW does worse than one built from OLD. The first line gives four things in order: the kind (`reference`), the resource type (`anthropic_beta_agent`), the stage (`validate`), and the file (`parts/output.t0_49`). The indented lines underneath are either Terraform's message or the values that differ. In this case it is Terraform's message, an "Unsupported attribute" error for `name`.